**Error codes of Set Connector Request Block**

Set Connector Request Block, an endpoint of the Claude API's beta Connectors API for Claude Enterprise organizations, can return the general HTTP errors like any method, plus two specific codes. `sandbox_egress_restricted` comes with HTTP status 403. `block_not_recorded` comes with HTTP status 503 and means that the waiting members were denied but the Connector Request Block could not be recorded, so the request should be repeated. Each code is the value of `error.details.error_code` in the response body.